**From 120 steps to one**

A workflow of 120 steps became a single-step agent with comparable results in one case study, which Stephen O'Brien equated to a 100x improvement in time-to-value. He offered this example while explaining that less time goes into building workflows when the AI "can do the plumbing on the fly when running." O'Brien, Product lead at Tines, was describing the Tines Agents feature in Anthropic's customer case study.